Who picked the name of a file in a Managed Agents session? Either the agent did or the uploader did, and for that reason Java code should keep the name out of the path it writes to. For each `entry` returned by the beta call `client.beta().files().list(...)` in the Anthropic Java SDK, treat `entry.filename()` as something to display, as in `System.out.println(entry.id() + " " + entry.filename())`. The save location comes from the file ID: with `outDir` as the output folder, write to `outDir.resolve(entry.id())`.